**Is there a faster support route for a business-critical Claude outage?**

*We're on Claude Enterprise and something critical is down for our whole organization. Is there a priority lane, or a phone number we can call?*

There is a prioritized path, but it runs through the support messenger, not a phone line; Anthropic doesn't offer phone support. Organization owners and admins on qualifying Enterprise plans see prioritized options in the messenger for a business-critical outage. Two conditions apply: the plan has to be a qualifying Enterprise plan, and the person writing in has to be an owner or admin of the organization. If you hold neither role, ask someone who does to open the conversation. In Claude, the messenger is under your initials or name in the lower left corner, then "Help," then "Get help."